**Approvals in async tools sessions hold one call**

An approval in a Claude Managed Agents (beta) session with async tools holds only the tool call it belongs to. Async tools let the agent continue while calls are open, and that includes calls that wait on the client. While one call waits for a `user.tool_confirmation` event, which carries the client's decision, the agent's other work doesn't stop. A developer who relies on an approval to hold back an action has to account for this limit.